**Q: When a sponsor files a new IND safety report, does it have to say anything about earlier reports, or can it stand alone?**

It has to look back. The FDA clinical protocol template in Anthropic's clinical-trial-protocol skill quotes 21 CFR 312.32(c)(1), which places two requirements on each Investigational New Drug (IND) safety report. First, the sponsor must identify all IND safety reports previously submitted to FDA concerning a similar suspected adverse reaction. Second, the sponsor must analyze the significance of the suspected adverse reaction in light of previous, similar reports or any other relevant information.